**Which failures a Java client repeats on its own**

Suppose a Java service calls the Claude API and gets back a 429 Too Many Requests, a 409 Conflict, a 408 Request Timeout, or a server error in the 5xx range. Or suppose the connection fails or times out. In each of these cases the Anthropic Java SDK can resend the request without any retry loop written by the developer, because these are the error types on the SDK's retry list.